**My script checks that every ID in `plugin_ids` starts with `plugin_`, and it choked on one Claude Tag Bundle. Is the API returning bad data?**

An entry without that prefix can be valid. In the response of Get Bundle Plugins, the beta Claude API endpoint `GET /v1/organizations/claude_tag/bundles/{bundle_id}/plugins`, each entry of `plugin_ids` starts with `plugin_`, as in `plugin_01JyHfbRkZvD1gW7oTqXc3Ne`, with one exception: an entry that was added in claude.ai can have another form.

If a Plugin was added to that Bundle in claude.ai, that would account for what your script hit. Loosen the check so that it accepts any string in the array, because the `plugin_` prefix isn't guaranteed for entries added that way.